**The Scheduled tasks toggle for Team and Enterprise organizations**

The **Scheduled tasks** toggle, found at **Organization settings > Capabilities > Remote sessions**, controls whether members of a Team or Enterprise organization can use Claude Code cloud scheduled tasks (research preview). While an Owner has it off, the `/schedule` command is unavailable, and no local configuration can change that. Members need to ask an Owner to turn it on. Before v2.1.227, `/schedule` still appeared with the toggle off, and claude.ai rejected the task when Claude tried to create or run it.